# Briefing: What the Zoom Plugin for Claude Covers

**Subject.** Anthropic's GitHub repository anthropics/knowledge-work-plugins holds a Zoom plugin under `partner-built/zoom-plugin`. It supports developers who plan, build and debug Zoom integrations with Claude.

**Purpose.** The plugin spares its user from working through Zoom's whole doc tree before starting. It helps with four tasks: choosing the right Zoom surface, shaping an implementation, debugging failures and routing into the right references.

**Product reach.** Four slash workflows, meaning commands that start with a slash, target individual Zoom products. Team Chat user or chatbot integrations come from `/build-zoom-team-chat-app`. Zoom Phone work around Smart Embed, APIs and events goes through `/build-zoom-phone-integration`. For Contact Center, `/build-zoom-contact-center-app` handles app, web or native integrations, and `/build-zoom-virtual-agent` handles web or mobile wrapper integrations for Virtual Agent.

**Support when something breaks.** A team with a broken integration can run `/debug-zoom`, which triages the problem and isolates the failing layer. The README illustrates it with webhook signature verification that fails in production but not locally.

**Dependencies.** The bundled skills are enough for the plugin to work standalone. Its README describes it as "supercharged" once Claude can use the Zoom MCP servers bundled in `.mcp.json`, and points to `CONNECTORS.md` for the connectors.

**Portability and license.** Although packaged first as a Claude plugin, it ships an `AGENTS.md` for agent ecosystems that rely on a repo-level discovery file. The `skills/` tree with its `SKILL.md` files is the reusable core. The license is MIT.